`/client-intake` is the structured intake command in Claude for Law School Clinics, a plugin in Anthropic's anthropics/claude-for-legal repository. Students run it to work from practice-area templates, and it adds cross-area issue spotting, conflict flags and triage. The README lists one explicit limit on the command: it does not decide whether the clinic should take the case.